# Comparing the Files of the `eval-audit-and-sweep` Skill

The Claude Code skill used in Anthropic's "Picking the Right Model" workshop (Code with Claude) consists of one entrypoint and three reference files:

```
.claude/skills/eval-audit-and-sweep/
├── SKILL.md
└── references/
    ├── audit.md
    ├── sweep.md
    └── tau2-bench.md
```

`SKILL.md` routes to the workshop's two phases, the audit and the sweep. The references differ in purpose and in how general they are.

| File | Role | Applies to |
|---|---|---|
| `audit.md` | Phase 1 eval health checklist | Framework-agnostic |
| `sweep.md` | Phase 2 grid, instrumentation and plotting | Any eval |
| `tau2-bench.md` | Sweep specifics | tau2-bench |

`audit.md` concerns the quality of the evaluation suite itself. It collects common "gotchas" under task design, harness design, metrics hygiene and grader design, the last of which includes LLM-judge biases. The workshop README says these flaws quietly erode an eval's ability to deliver a high-signal verdict on the better model for a use case.

`sweep.md` concerns running the comparison. It describes wrapping an eval in a model x thinking x effort grid and instrumenting pass rate, cost and latency for every cell. The result is three comparison plots with a one-sentence recommendation.

`tau2-bench.md` is specific to one benchmark, Sierra's tau2-bench. From it Claude knows the 20 stratified airline `--task-ids` and the exact places in `llm_agent.py` to patch, so that env vars inject `thinking` and `output_config.effort`. It explains how pass rate, `agent_cost`, output tokens and generation time are read from `results.json`. It also covers emitting `sweep_tokens.png`, `sweep_cost.png` and `sweep_latency.png`.